**Migration guide: from a hand-started session to a scheduled deployment**

Someone who starts the same Claude Managed Agents session by hand every week can move it to a *deployment*, which fires sessions on a schedule. The API is in beta (`anthropic-beta: managed-agents-2026-04-01`), and the Python and TypeScript SDKs add that header on `client.beta.deployments.create`.

1. Copy `agent` and `environment_id`. Both are required on CreateDeployment, and `agent` takes the same shapes that CreateSession allows.
2. Give the deployment a `name`, and bring over `async_tools` if the session used it.
3. Put the opening instruction in `initial_events`.
4. Add `schedule`, a cron object made of `type`, `expression` and `timezone`.
5. Carry across optional session settings such as `resources`, `vault_ids` and `budget`. Deployments support them just as CreateSession does.

```json
{
  "name": "Weekly compliance scan",
  "agent": "agent_abc123",
  "environment_id": "env_abc123",
  "async_tools": { "type": "enabled" },
  "initial_events": [
    { "type": "user.message", "content": [{ "type": "text", "text": "Run the weekly compliance scan." }] }
  ],
  "schedule": { "type": "cron", "expression": "0 20 * * 5", "timezone": "America/New_York" },
  "budget": { "type": "limit", "max_list_cost": { "amount": "2500", "currency": "USD" } }
}
```

The budget changes character in the move. Its amount is still in cents (`"2500"` is $25.00), but it is now copied onto every session that the deployment fires. A deployment's budget can also be added where there was none and put back after being cleared, which a session's budget cannot.

To finish, read the response. It includes `status`, `paused_reason` and `schedule.upcoming_runs_at`, and the last of these lists the next fire times for comparison with the intended schedule.